An organization on a Standard or Premium seat plan needs usage credits enabled before a group can share one monthly Claude budget, and on such a plan the shared amount covers usage credits only. Usage-based Enterprise plans also have the feature. Anthropic calls it pooled budgets and announced it in the Claude changelog as "A team can now share one monthly budget."